Turning thinking off is the steepest capability trade among the latency levers on the Claude API. The setting removes the thinking tokens, which are the tokens a model spends reasoning apart from its visible reply. With those tokens gone, the task usually finishes sooner. The price can be a large share of answer quality, so the change belongs on the application's eval (its set of scored test tasks) before it ships. Only some Claude models accept the setting.